Before setting up a new engagement, a small-firm attorney wants to gather the right information so the setup goes quickly. The intake interview for `/commercial-legal:matter-workspace new <slug>`, in the commercial-legal plugin of Anthropic's claude-for-legal repository, covers seven items. It asks for the client (the party represented, or the internal business unit if in-house) and the counterparty, which may be more than one party. It asks for the matter type and the confidentiality level. Key facts take 2–5 sentences on what the matter is about, who the stakeholders are and what is at stake. Matter-specific overrides to the practice playbook come next, such as "client requires 24-month LoL cap not 12". Last are related matters, given as the slugs, or short names, of connected matters.